# Worked example: reading user and tool objects in the Claude beta Analytics API

An engineer is writing a parser for the Claude platform's beta organization Analytics API and begins with member-level data. The relevant call is List User Activity, which returns per-user activity for a given day and pages through results with a cursor.

```
GET /v1/organizations/analytics/users
```

For grouping user activity, the API defines `BetaAnalyticsUserGroupBy`. The engineer finds that `"rbac_group_id"` is its only value.

Next comes the `BetaAnalyticsUser` object, which represents a user in the organization. Its three fields are shown here with an illustrative email address:

```json
{
  "type": "user",
  "id": "user_...",
  "email_address": "dana@example.com"
}
```

The `type` field is always `"user"`. The `id` field is a tagged user identifier in a form such as `user_...`, and `email_address` holds the user's email address.

The engineer then models Claude Code tool decisions. `BetaAnalyticsToolActions` holds accepted and rejected counts per tool for Claude Code file modification tools. A `BetaAnalyticsToolActionCounts` object carries the counts for one tool type, as in this sample with illustrative numbers:

```json
{
  "accepted_count": 18,
  "rejected_count": 2
}
```

In the sample, 18 tool proposals were accepted and 2 were rejected. Adding the two fields gives 20 decided proposals for that tool type, of which 90 percent were accepted.